**Q: Our app sometimes takes well over a week to answer an agent's tool call, because a person has to look at it. I heard idle volumes get wiped after 7 days. Will we lose the workspace? We run self-hosted Claude Managed Agents on Docker Compose.**

No, the files stay. A session that is waiting for your client or a worker to answer a tool call keeps its `/workspace` volume for as long as it waits.

The 7-day removal you heard about covers a different state: a session that is idle with no tool call waiting. That session's volume is removed 7 days after its last turn. Your sessions have a call pending, so a wait of ten days, for example, doesn't cause the Docker Compose stack to remove the volume.